**Claude Tag admin settings and individual messages**

The Claude Tag admin settings are where an organization manages Claude Tag, which is Claude working inside a team's Slack channels. These settings contain no page that shows admins the individual messages people send Claude, and Slack has no such page either. Their **Activity** page, available to Owners, lists scheduled work, memory files, and network events. An admin who belongs to a Slack channel can still read the threads where Claude works in that channel, as any other member can.